A claims operations director sees the company's library of agent procedures swelling, with overlapping entries nobody remembers writing. In its October 2026 article on building agents, Anthropic says skills fit when an agent needs to know how a team does its work: the steps, rules, and judgment calls that a specialist subagent's prompt used to hold. To prevent skill sprawl, it suggests DRIs on each team who own their skills and make sure they are well crafted, distinct, and shipped with appropriate evals. Two commands help. `/skill-creator` authors new skills that start well-formed and audits existing ones to trim, deduplicate, and restructure them. `/skill-doctor` shows what each skill in the library costs and how often it is actually used, so dead weight can be deleted.